**The `marketplace` parameter of the `install-plugin` URL**

`marketplace` is a query parameter of the Claude Code VS Code extension's `install-plugin` URL. It takes the source of the marketplace that lists the plugin, in one of three forms:

- a GitHub `owner/repo`
- an `https://` URL
- a git SSH address, such as `git@github.com:owner/repo.git`

The marketplace's name isn't accepted as a value. This link uses the `owner/repo` form:

```text
vscode://anthropic.claude-code/install-plugin?plugin=code-review&marketplace=anthropics/claude-plugins-official
```